Finding the files that belong to one Claude Managed Agents session means scoping a file listing to that session. A Go program sets two parameters for this: the session ID in `ScopeID`, and the Managed Agents beta constant in `Betas`. It then loops while `files.Next()` is true, reads each item with `files.Current()`, and checks `files.Err()` afterwards. The Anthropic Go SDK method that produces this iterator and handles paging is `client.Beta.Files.ListAutoPaging`:

```go
params := anthropic.BetaFileListParams{
    ScopeID: anthropic.String(session.ID),
    Betas:   []anthropic.AnthropicBeta{anthropic.AnthropicBetaManagedAgents2026_04_01},
}
files := client.Beta.Files.ListAutoPaging(ctx, params)
for files.Next() {
    fmt.Println(files.Current().ID)
}
if err := files.Err(); err != nil {
    panic(err)
}
```